Kwame's team has configured a workspace with its own encryption key and its own storage bucket. He has checked both setups twice, yet requests to Claude still return HTTP 400.

The obstacle may be approval rather than configuration. The Claude API's Messages API (`POST /v1/messages`) reports it in `error.details.error_code` with one of two values. `cmek_not_approved` concerns customer-managed encryption keys, and `storage_not_approved` concerns keeping data in a customer-owned storage bucket.

Both codes mean that Anthropic has not approved the feature for the organization, project or user profile that the request applies to. They also appear when Anthropic has paused or withdrawn an approval, so a setup that used to work can begin to return them. If Kwame did not expect the error, he should contact Anthropic.